# Design Note: Persistence and Live Delivery in the Email Agent's UI State System

The UI State and Components System in the email agent demo (anthropics/claude-agent-sdk-demos, TypeScript and React) treats data and presentation as separate concerns. State is independent of how it is drawn, and components visualize it and can trigger actions from the UI. Full TypeScript support with generics keeps the state typed. Two mechanisms support this split, and each has its own checks.

## Storage

State is kept in SQLite and survives across sessions. All state changes are also logged to JSONL, which forms an audit trail. When data fails to persist, the checks concern storage. The database must contain the `ui_states` table, and a migration is run if needed. The state ID has to be consistent between get and set calls. The logs in `.logs/ui-states/` record state updates and are worth reading.

## Delivery

Changes reach the browser in real time over WebSocket. The server keeps data and rendering in different messages. `ui_state_update` reports updated state through `stateId: string` and `data: any`. `component_instance` hands over something to render through `instance: ComponentInstance` and `sessionId: string`.

When updates do not arrive, the checks concern the connection and the server setup. The WebSocket connection must be active, the browser console should show no WebSocket errors, and `UIStateManager` must be initialized in `server.ts`.

## Development loop

`UIStateManager` also handles template discovery and hot reload. A template is the definition of a state's ID, name, description and initial value, and templates reload automatically when their files change.